**Does one strict setting make the rest unnecessary?**

No. Each part of an agent deployment is bounded by its own controls, and tightening one leaves the others' work undone. Networking shows the gap clearly: a short list of permitted hosts still leaves the agent able to use a credential against any host on that list. The principle in Claude Managed Agents (beta) is that the limits do not replace each other.